Apple provides instructions for updating an app by hand in the App Store: go to the account screen through "My Account" or your photo at the top, scroll to the pending updates, and choose "Update" beside the app. Those Apple instructions are the ones to use for Claude for iOS when its latest features aren't showing. Where an organization on an Enterprise plan installed the managed version, Claude for Intune, through Intune, IT decides the timing of updates.